Limiting what a Claude Code subagent can call is done in its YAML frontmatter, either by listing the tools to grant or by listing the tools to take away. If the same tool appears in both lists, removal wins and the subagent doesn't get it. The granting field is `tools`, and the removing field is `disallowedTools`, shown here:

```yaml
---
name: no-writes
description: Inherits the available tools except file writes
disallowedTools: Write, Edit
---
```